Before a Claude Code session enters `bypassPermissions` mode, where everything runs without asking, a dialog asks you to confirm. It shows up whether you passed `--dangerously-skip-permissions` or configured `defaultMode: "bypassPermissions"`. Accept it one time and Claude Code records the choice in your user settings, `~/.claude/settings.json`, as `"skipDangerousModePermissionPrompt": true`. That value is what causes the dialog to be skipped, and you can also set it yourself.